A solo litigator preparing a motion wants to research the law, look at the court docket and think through case strategy inside Claude, with every point traceable to an authority she can open. The Clio plugin in the Claude marketplace is built for this. It brings Vincent's legal intelligence into Claude; Vincent is Clio's legal AI agent. Through the plugin she can research the law, analyze dockets and develop case strategy using Clio Library and Clio Docket, and the results come with citations back to the underlying sources. She adds the plugin from its marketplace page with the Add to Claude button. The plugin requires Clio Work, and the features and jurisdictions she gets depend on her plan.